**Design note: why Claude Code's worktree-isolation guard blocks unresolvable paths**

A Claude Code session isolated in a worktree is meant to leave the shared checkout (the main checkout) alone. The worktree-isolation guard enforces this by examining two things: where a write goes, and which working directory a command uses. Its scope includes interactive and background sessions isolated in a worktree, as well as worktree-isolated subagents.

**The earlier approach.** Before v2.1.217, the guard compared path spellings and left symlinks unresolved. A write routed through a symlink could therefore land in the shared checkout without being blocked.

**The current approach.** The guard resolves symlinks and then checks that the operation stays out of the shared checkout. When it can't reduce a path to one verifiable location, it blocks the operation:

```text
This write was blocked because the path is spelled in a form that cannot be safely resolved (for example through a symlink storing a raw dot segment, a network-share or device-namespace shape, or an unreadable ancestor directory). If the file is inside the worktree /path/to/worktree, address it by its direct symlink-free path instead.
```

**The cost to the user.** In most cases you do nothing. Claude receives the complete text as a tool error and tries again with the direct path that the message names.

**The recurring case.** A block that returns for one particular file likely points to a committed symlink with `..` in its target, for instance `docs/current -> ../README.md`. Ask Claude to make the change in the target file through its real path and to avoid the link.